While preparing her own Model Context Protocol proposal, Noor found a four-item checklist at the end of SEP-2484 and began wondering how she would publish a maintainers file for it.

She can stop. SEP-2484 (Process, created 2026-03-27, Final) listed those items as prerequisites for its own `Final` status. They were its reference implementation checklist, not ongoing process requirements. The work, all concerning the MCP conformance repository, was:

- the structured traceability file format (`sep-NNNN.yaml`) and its schema
- the scenario scaffolding tool
- conformance harness support for a draft spec-version tag as a negotiable protocol version
- a published `MAINTAINERS.md`, with the repository listed in MCP governance documentation

What SEP-2484 asks of Noor is different. If her SEP is Standards Track and changes observable protocol behavior, a conformance scenario and a complete traceability file must be merged before it is marked `Final`.